**What is Verity by Codacy, and what is it supposed to do?**

Verity by Codacy is a plugin listed in the Claude marketplace, where it is described as "a pair programmer for coding agents." According to that listing, Verity works alongside the coding agent and looks for three kinds of problems: logic errors, intent gaps and security flaws. The listing says it catches them before the code reaches Git. When Verity finds a problem, it hands the fix back, so the check happens while the agent is working and ahead of the point where the code goes into Git.